**Am I right that when clinical-note-extract leaves a field empty, the review table still tells me why, and can even quote the note?**

Yes. In the review table of the clinical-note-extract skill, from Anthropic's anthropics/healthcare repository, a null value carries one of three statuses giving its reason: `not mentioned`, `unclear` or `redacted`. Whether a quotation appears in the span column, which holds verbatim note text, differs by case in the skill's sample table. There, `smoking_status` is null with status `redacted`, and its span still shows "tob: [REDACTED]", the text containing the redaction marker. By contrast, `dlco_percent_predicted` is null with status `not mentioned`, and its span cell holds only a dash.